Suggestions for changing a skill have no place in benchmark notes, since they are reserved for the improvement step. Subjective verdicts like "the output was good/bad" are excluded as well. Guesses about causes that lack evidence stay out, and so does anything that merely restates the run_summary aggregates already calculated for the benchmark. These four exclusions make up the "DO NOT" list in the benchmark guidelines of `agents/analyzer.md`, the analyzer agent definition in Anthropic's skill-creator plugin.